**Add > Add marketplace for team testing of a Claude plugin**

**Add > Add marketplace**, on the plugins page in claude.ai at https://claude.ai/customize/plugins/yours, takes the URL of a Git repository set up as a marketplace, meaning a repository whose `marketplace.json` lists plugins. Teams use it to test a plugin together. The author pushes the plugin folder to that repository in place of uploading a zip, and each tester adds the marketplace with the repository URL. Every tester then installs the same copy of the plugin.